Steering analysts toward the alerts that most need human judgement is the purpose of automated first-pass investigation. Under this approach, no inbound security alert reaches a person until a model has looked into it. Anthropic's Zero Trust for AI agents guide recommends the practice for every alert and assigns the work to a triage agent. That agent's reach is limited: its access to the SIEM (security information and event management system) is read-only, and its set of query tools is well scoped.